**Automating routine steps in plain words**

Creating an onboarding project every time a deal is won is routine work, and so is assigning a bug and setting its due date once it becomes critical. Fibery handles steps like these with rules and buttons, and a user can request them from Claude in ordinary language. The Claude marketplace offers this through the Fibery plugin, which connects Claude to the user's Fibery workspace.